**Parameter reference: `expires_in_seconds` (Claude Files API, Python SDK)**

*Where it goes.* The Files API stores files that Messages API requests reference by `file_id`. `expires_in_seconds` is an optional argument to the upload call, `client.files.upload()`, and it sets when the stored file expires.

*Accepted values.* The value is a whole number of seconds, and the clock starts at the upload. The floor is 3,600 (1 hour). The ceiling is 7,776,000 (90 days).

*Example.* This upload expires 86,400 seconds after it is made, and the script prints the resulting time:

```python
import anthropic
from pathlib import Path

client = anthropic.Anthropic()

temporary = client.files.upload(
    file=Path("report.pdf"),
    expires_in_seconds=86400,
)
print(temporary.expires_at)
```

*Related field.* `expires_at` holds the expiry time. Whether it comes back depends on how the request is made. Calls through `client.files` with no beta header, like the one above (SDK 0.124.0 or later), always receive it. Requests that still send the older `files-api-2025-04-14` beta header receive it only for files that have an expiry.

*Mutability.* None. The expiry chosen at upload is final; it can be neither extended nor shortened afterward.

*Effect on messages.* Once the file has expired, a message that references it fails. Pick a value that outlasts the last request that will use the `file_id`.

*Warning.* An expiry does not act as a guaranteed-deletion control. Before depending on it for data handling, read "File expiration" at `https://platform.claude.com/docs/en/build-with-claude/files.md`.